Claude Duet (research preview) can use the apps that a person has already connected in Claude. The recommended order for setup is email and calendar first, followed by the apps where the person's work is, such as Google Drive, HubSpot, QuickBooks or Docusign. Access to these tools is managed in the person's Claude settings. Claude Duet can do more once it knows the work, so connecting the tools it lacks is an early step.